**Rewriting a Java service in Rust**

An air-cargo tracker is moving its document service from Java to Rust, and the engineer needs to know how the calls that store waybills for Claude translate. Anthropic's two SDKs name the Files API identically: `client.files()` is the stable namespace and `client.beta().files()` is the beta namespace, meant for Files features in beta. The spelling differs when adding a beta, with `.addBeta()` in Java and `.add_beta()` in Rust.

Behavior can differ too. Java's beta namespace sent the old `files-api-2025-04-14` header until release 2.59.0 stopped it. Rust's has never sent it, starting from 0.1.0, the first release. A Java service older than 2.59.0 that pages through `client.beta().files()` with `after_id` therefore can't be ported line for line. Without that header, lists use `page` and `next_page`, and `before_id` or `after_id` returns a 400 error.